**Q: What's the minimum configuration to get a refused Claude request retried on another model from my own code, and in what order are the models tried?**

A: Give the client-side refusal fallback middleware (beta) a fallback list. Every SDK that ships the middleware has this option: Python, TypeScript, C#, Go, Java, PHP and Ruby. It has no default, so the entries are yours to supply.

The trigger is a Create a Message response with `stop_reason: "refusal"`. The refusal's category makes no difference, since all categories count. Once that stop reason appears, the middleware works through your entries in the order you wrote them, so put the model you most want to answer first. One streaming caveat applies: a refusal with no credit token can be returned to you instead of retried, depending on the SDK and on whether output had started.